**I named our deployment role `anthropic-efs-deployer` to keep things tidy. Any reason not to?**

Rename it. The bucket policy in Anthropic's Enterprise Frontier Safeguards (EFS) CloudFormation template denies every IAM role whose name begins with `anthropic-efs-`. The only exception is for roles in the same AWS account that have no path and whose names begin with `anthropic-efs-<RoleDigest value>-`, where `RoleDigest` is the 20-character parameter that makes the stack's role names its own. Your `anthropic-efs-deployer` role doesn't fit that exception, so the bucket would refuse it. Any role of yours that needs the bucket, the deploying role included, should have `anthropic-efs-` in neither its name nor its path.